**I expected the legal-clinic plugin's `research-start` skill to name the leading cases for my issue. Doesn't it?**

No, it points to areas of case law and leaves the cases to you. The skill, from Anthropic's anthropics/claude-for-legal repository, tells Claude: "Not cases — *areas*. The student finds the cases."

Its habitability example gives four areas. The first is state Supreme Court or appellate decisions on the implied warranty of habitability, where you look for the leading case establishing the doctrine. The second is which conditions qualify, heat in particular. The third is procedural prerequisites, such as giving notice, withholding rent or escrow. The last is the remedy: an offset against rent owed, or a separate damages claim.